**Bitmovin connector: encoding and documentation tools**

The Bitmovin connector for Claude lists one tool in its encoding group and three in its documentation group. The encoding tool is `encoding_ask_bitmovin_encoding`. All three documentation tools carry the `general_docs_` prefix:

```
general_docs_ask_bitmovin_docs
general_docs_fetch_docs_page
general_docs_search_bitmovin_sdk_examples
```

These names appear in the connector's entry in the Claude marketplace.